**Q: How long does Claude's prompt cache last? I figured it expires five minutes after it's written, no matter what.**

Five minutes is the default lifetime, but the clock is not fixed at the first write. Every use of the cached content refreshes it, at no extra cost, so steady traffic keeps it alive. For background, prompt caching reuses a cached prompt prefix from a recent request to reduce processing time and cost.

A 1-hour lifetime is also available. Its cache write price is higher than that of the 5-minute default. Consider it when requests sharing a prefix tend to arrive more than five minutes apart, so the default lifetime would lapse between them.